"Forum-Derived Top Questions (Video SDK)", a reference in the Zoom plugin of Anthropic's knowledge-work-plugins repository, counts the developer's inputs among its ask-first routing questions. It says to check which of these values a Zoom Video SDK developer has: `sdkKey`, `sdkSecret`, `topic`, `userName`, `password` and the signature. The reference marks `sdkSecret` as server only.